**I went through the Supplemental Anthropic Interviewer Privacy Policy looking for how long my interview data is kept and how to make a rights request, and found no retention period. Where is it?**

Those details live in the main Anthropic Privacy Policy. The supplement, which applies to participants in Anthropic research studies, surveys, or interviews, points to the corresponding sections of the Privacy Policy for four topics: your rights and how to exercise them, how long personal data is retained, international data transfers, and how to contact Anthropic, including its Data Protection Officer. To exercise your rights as a participant, you can submit a request to Anthropic by email.